The steps **Request access in AWS** and **Check the models and set the retention mode** differ in scope when you set up zero data retention (ZDR) for end customers, meaning your company's customers, on Amazon Bedrock. The first is performed a single time for each AWS account and isn't repeated per region. The second, which checks your models and then changes the retention mode to `none`, is carried out in each AWS region that you use, and only in accounts that have ZDR.